**Q: I'm tired of working out which content block to tag for prompt caching. Can the Claude API pick the spot for me?**

Yes. Put `cache_control` at the top level of the request body you send to the Claude Messages API (`POST /v1/messages`), alongside fields such as `model` and `messages`. Claude's API then finds the last block in the request that can be cached and applies a cache_control marker to it automatically, so you don't have to attach the marker to that block yourself. The field is optional and may also be `null`. Its value is a `CacheControlEphemeral` object, the same type that individual blocks such as tool results accept in their own `cache_control` field.